**Why Microsoft 365 tools asked again after "Always allow"**

People on third-party Claude Desktop deployments who had chosen "Always allow" could see permission requests return with v19.39161.1, released on December 17, 2026. Nine tools of the built-in Microsoft 365 connector asked once more, scheduled tasks included. That update extended what Claude could do through the connector. It could look for flagged email, and it could switch a message between read and unread as long as `Mail.ReadWrite` was part of `scope`. Locating a SharePoint site became possible as well, through the tool called `sharepoint_find_site`.